With six candidate improvements and room for two this quarter, the head of product at an e-learning company wants a repeatable way to compare them.

The synthesize-research skill in Anthropic's product-management plugin scores opportunities on a simple matrix with four dimensions. The first is impact, which the skill calculates like this:

```
(Users affected) x (Frequency) x (Severity) = impact score
```

The second is evidence strength, or how confident the team is in the finding. The third is strategic alignment: whether the opportunity fits company strategy and product vision. The fourth is feasibility, which asks whether the team can realistically address it given technical feasibility, resource availability and time to impact.

He would compute an impact score for each of the six, then rate each on the other three dimensions before choosing.